**Finding headers after a Claude request throws (PHP)**

A request that ends in an exception never assigns its return value, so code that planned to read headers from the result has nothing to read them from. The Claude API PHP SDK covers this case through the exception object. With the caught exception stored in `$e`, the headers of the failed call are available on its `response` property, written `$e->response`.